**External keys list via Google Cloud**

*Claude on Google Cloud, Anthropic managed. What URL and auth for listing our org's external keys?*

On Google Cloud (Anthropic managed), call `claude.googleapis.com` and use a gcloud access token as the bearer token. The List External Keys path, `/v1/organizations/external_keys`, is appended after a prefix that names your project, the `global` location and `claudeOrganization/invoke`:

```bash
curl https://claude.googleapis.com/v1/projects/$ANTHROPIC_GOOGLE_CLOUD_PROJECT/locations/global/claudeOrganization/invoke/v1/organizations/external_keys \
    -H 'anthropic-version: 2026-10-21' \
    -H "Authorization: Bearer $(gcloud auth application-default print-access-token)"
```

Set `ANTHROPIC_GOOGLE_CLOUD_PROJECT` to your Google Cloud project before running it. The command `gcloud auth application-default print-access-token` runs inline and supplies the token for the `Authorization` header.